# Finishing a Zoom Cobrowse SDK integration: the agent view and what follows

Collaborative browsing, or cobrowsing, is the subject of the `cobrowse-sdk` skill in the Zoom plugin, found at `partner-built/zoom-plugin` in Anthropic's `knowledge-work-plugins` GitHub repository. The skill's "Get Started" reference shows how to integrate the Zoom Cobrowse SDK into a website for sessions that the customer initiates.

Setting up the agent view is the last of four steps in that reference. Before it come obtaining SDK credentials (step 1), standing up a token server (step 2), and adding the customer SDK to the website (step 3). The first three steps let a customer open a session, and the fourth gives an agent a way into it.

Agents join through an iframe, an HTML element that embeds one page inside another:

```html
<iframe
  src="https://cobrowse.zoom.us/agent?pin={PIN}"
  allow="camera; microphone"
></iframe>
```

Two attributes appear on the element. The `src` attribute points to `https://cobrowse.zoom.us/agent?pin={PIN}`, where `{PIN}` is a placeholder for the session's PIN. The `allow` attribute is set to `camera; microphone`.

With the four steps complete, the reference lists three next steps and links each one to its own anchor in a separate `features.md` file. Privacy masking is to be configured (`features.md#masking`), annotations are to be set up (`features.md#annotations`), and Bring Your Own PIN is to be implemented (`features.md#byop`). These three items sit outside the basic four-step integration, which ends at the agent iframe.